Grace, a junior counsel, is about to run her first proposed AI feature through review and wants to be able to rely on the legal references that come back. The cold-start-interview skill of the ai-governance-legal plugin, in Anthropic's claude-for-legal repository, advises one step before the first triage (the check that sorts a use case as approved, conditional or not approved): connect a research tool.

The difference shows up in the citations. Without a research tool, the plugin flags every citation as unverified. With one, it verifies citations against a current database. How Grace connects depends on where she works. In Cowork she goes to Settings → Connectors. In Claude Code she authorizes when a skill prompts her. Either way the output remains a draft for attorney review.